Buttons, forms, dropdowns and images can all be placed in a Zoom Team Chat message by using rich cards. Such messages appear as sent by the bot and are posted with `POST https://api.zoom.us/v2/im/chat/messages`. The Zoom plugin's `build-zoom-team-chat-app` skill, in Anthropic's knowledge-work-plugins repository, lists rich cards as a feature of the bot-type integration, the Chatbot API.